**To replay a saved Zoom webhook the way the Zoom plugin suggests, I have to POST the file back to my server over HTTP, right?**

No. The replay function in the testing guide of the Zoom plugin, a partner-built Claude plugin in Anthropic's knowledge-work-plugins repository, makes no HTTP request of its own. It loads the saved file and calls the processing function directly:

```javascript
async function replayWebhook(filename) {
  const payload = JSON.parse(fs.readFileSync(filename));
  await processWebhook(payload);
}
```

`replayWebhook(filename)` takes the path of a webhook payload saved earlier as JSON. It reads the file with `fs.readFileSync(filename)`, turns the contents back into an object with `JSON.parse`, and then awaits `processWebhook(payload)`, the function that handles the event.